Should a bike-repair shop's assistant nudge Claude whenever it goes silent after a parts lookup? The developer is tempted to make that the first fix, but the order matters.

For empty Claude Messages API responses with `stop_reason: "end_turn"` (natural completion), the first step is correcting the message structure: no text blocks immediately after tool results. A continuation prompt is a last resort for empties that persist, and it goes in a new user message, since sending the empty response back unchanged won't help. In Python:

```python
response = client.messages.create(
    model="claude-opus-5-6", max_tokens=1024, messages=messages
)

if response.stop_reason == "end_turn" and not response.content:
    messages.append({"role": "user", "content": "Please continue"})
    response = client.messages.create(
        model="claude-opus-5-6", max_tokens=1024, messages=messages
    )
```

The prompt isn't for every case. If the shop uses async tools and a call answered with `status: "running"` is still in progress, it skips this prompt and follows the async tool procedure for empty responses.